Numbered items in a Word document built with the `docx` JavaScript library come from a level defined in the Document's numbering config. In the `docx-js.md` tutorial of the resume-generator demo (anthropics/claude-agent-sdk-demos), such a level is left-aligned and indented with `left: 720, hanging: 360`. The two settings that make it a numbered level are `text: "%1."` and `format: LevelFormat.DECIMAL`:

```javascript
{ reference: "second-numbered-list",
  levels: [{ level: 0, format: LevelFormat.DECIMAL, text: "%1.", alignment: AlignmentType.LEFT,
    style: { paragraph: { indent: { left: 720, hanging: 360 } } } }] }
```